Update Federation Rule is a beta Claude API endpoint, `POST /v1/organizations/federation_rules/{federation_rule_id}`, that partially updates a federation rule, the authorization rule binding an external OIDC identity to Anthropic. When the call succeeds, it answers with HTTP 200 and the rule as a `BetaFederationRule` JSON object whose `type` is `"federation_rule"`. The bearer credential must be an OAuth access token with the `org:admin` scope; Admin API keys are not accepted.

```bash
curl https://api.anthropic.com/v1/organizations/federation_rules/$FEDERATION_RULE_ID \
    -H 'Content-Type: application/json' \
    -H 'anthropic-version: 2026-10-21' \
    -H "Authorization: Bearer $OAUTH_ACCESS_TOKEN" \
    -d '{}'
```